**`context_window.used_percentage` and `context_window.remaining_percentage`**

`context_window.used_percentage` and `context_window.remaining_percentage` are two fields that Claude Code 2.1.6 added to status line input. One gives the used percentage of the context window and the other the remaining percentage. Their purpose is easier display of context window usage.

```text
context_window.used_percentage
context_window.remaining_percentage
```